**Which prices produced this estimate?**

Farid administers internal tooling at a logistics company. A per-model cost in an agent's log looks wrong, and he can't tell whether it was worked out from list prices, from a configured price table, or from neither.

In the Claude Agent SDK, the result message's `modelUsage` map holds one entry per model, and each entry has a `costBasis` field naming the price table that priced that model's latest request:

- `list` means list price.
- `managed` means a `modelPricing` table.
- `unknown` means neither matched the model ID.

In TypeScript, on a result message:

```typescript
for (const [modelName, usage] of Object.entries(message.modelUsage)) {
  console.log(`${modelName}: ${usage.costBasis}`);
}
```

The field requires Claude Code v2.1.246 or later, so Farid should confirm the version before relying on it. It describes the latest request for that model only. Whatever value it shows, `costUSD` remains a client-side estimate and not authoritative billing data.